**Q: I want the strongest Claude model I can call for a hard research agent. What string goes in the model field?**

Use `claude-fable-5-2`. That ID is Claude Fable 5.2, and it is the answer on the Claude API whether you ask for the "most capable" model or the "most powerful" one. The same ID applies when a colleague says just "Fable" with no number, or says "Fable 5.2" in full. Copy it exactly, with hyphens between the version digits, because a guessed or hand-built model ID causes an API error. To confirm the model's live limits from the Python SDK, query the Models API:

```python
m = client.models.retrieve("claude-fable-5-2")
m.max_input_tokens   # context window
m.max_tokens         # max output tokens
```